**Checklist: names that get mixed up between the Java and Rust Anthropic SDKs**

Problem: Claude Messages API code written from memory of one SDK uses names from another. Java and Rust invite this, since both build requests with `MessageCreateParams.builder()` (written `MessageCreateParams::builder()` in Rust) and send them through `client.messages().create(params)`. Go through these checks in order.

**1. Model constant.** For `claude-opus-5-6`, Java writes `Model.CLAUDE_OPUS_5_6` and Rust writes `Model::ClaudeOpus5_6`. The lookalike `Model::CLAUDE_OPUS_5_6` is the PHP form, and Ruby's is `Anthropic::Model::CLAUDE_OPUS_5_6`.

**2. Token limit.** The builder method is `maxTokens` in Java and `max_tokens` in Rust.

**3. User turn.** Java adds it on the builder with `addUserMessage`. Rust creates it first with `MessageParam::user` and passes it in an array to `messages`.

**4. Sending.** Rust follows the call with `.await?`. Java assigns the result straight to a `Message`.

**5. Printing.** A Java reply is read block by block: loop over `message.content()`, and let `block.text().ifPresent(...)` handle the text blocks only. Rust prints `message.text()` with no loop.

Correct Java:

```java
var params = MessageCreateParams.builder()
    .model(Model.CLAUDE_OPUS_5_6)
    .maxTokens(1000)
    .addUserMessage("Why is the sky blue?")
    .build();
Message message = client.messages().create(params);
for (var block : message.content()) {
    block.text().ifPresent(textBlock -> IO.println(textBlock.text()));
}
```

Correct Rust:

```rust
let question = MessageParam::user("Why is the sky blue?");
let params = MessageCreateParams::builder()
    .model(Model::ClaudeOpus5_6)
    .max_tokens(1000)
    .messages([question])
    .build();
let message = client.messages().create(params).await?;
println!("{}", message.text());
```